A fitness studio's developer uses the Claude API to generate a class-schedule web page. The prompt, written for an earlier Claude generation, says only "Make a weekly schedule page." After migrating to a current Claude model she gets a correct but static grid. She had pictured day tabs and cards that slide in.

Two migration habits apply. Prompts for current Claude models should be specific about the wanted behavior, describing exactly what the output should look like. Features such as animations and interactive elements should be requested explicitly when they are wanted.

Her revised prompt names each piece:

```text
Make a weekly class schedule page. Show one tab per day.
Clicking a tab swaps the class list. Animate each class card
sliding in, and expand a card on click to show the instructor.
```